Opening an account with another vendor takes months at a regional ferry operator, and the developer of its timetable chatbot does not want to wait. The company already has a cloud provider, with an account and billing in place.

Claude is available through four cloud offerings that let a team keep the account and billing it already has:

- Amazon Bedrock
- Claude Platform on AWS
- Claude Models on Google Cloud
- Microsoft Foundry

The developer's first step is to match the ferry company's provider to this list. A company on AWS has two candidates: Amazon Bedrock, which AWS operates, and Claude Platform on AWS, which Anthropic operates. A company on Google Cloud looks at Claude Models on Google Cloud, billed through Google Cloud. A company on Azure looks at Microsoft Foundry, which provides Azure-native endpoints and is billed through the Azure Marketplace.